A `compaction` block in a Claude Messages API request causes the API to ignore every content block that comes before it. The block holds the summary written by threshold compaction (beta header `compact-2026-01-12`). This leaves two ways to manage history: keep the original messages and let the API remove the compacted content, or drop those messages yourself and send only the block onward. Keep the originals if the block's `content` is `null`, and note that keeping them is the only approach that is always safe with async tools.